Account linking in sign-up from a connector, which belongs to the signing in with Claude beta, can depend on a fresh login. The case arises when the email address that Claude's sign-in provides matches an account already in your product and the person must log in to that account first. Your authorization server holds on to the authorization request that Claude sent and asks the person to log in again. A login to the matching account lets you link it and move on to your permission screen, where the person allows Claude access. A login to some other account must not produce a link.